**Q: Heard that the whole Claude Opus 4 generation was switched off. True?**

Only part of it. Three versions still resolve directly to their own IDs: Claude Opus 4.8 is `claude-opus-4-8`, Opus 4.7 is `claude-opus-4-7`, and Opus 4.6 is `claude-opus-4-6`. The retired ones are Opus 4.1 (August 5, 2026) and Opus 4, also called 4.0 (June 15, 2026). Replace either with Claude Opus 5.6, `claude-opus-5-6`. Opus 4.5 sits in between: it is deprecated and retires on 2027-01-22.

Those statuses and dates hold for the Claude API, Claude Platform on AWS, Claude Models on Google Cloud (Anthropic managed) and Microsoft Foundry. Amazon Bedrock and Claude Models on Google Cloud (Google managed) set their own schedules.